**Incident retrospective: a logo removed from a live app**

*Background.* The team operates a live Linked billing app, to which customers link their organizations so that the app can bill them for Claude API requests. The feature is part of Claude Platform OAuth, a Beta Service whose behavior can change and which might not be suitable for production use. The organization is on invoiced billing, so Anthropic invoices it for API usage and it holds no purchased prepaid credits.

*What happened.* An Admin opened the app in the Claude Console to prepare a rebrand. She removed the old logo, expecting to leave without saving and upload the new one the next week. The removal was already saved.

*Cause.* Under invoiced billing, uploading or removing a logo saves at that moment. The Console asks for no confirmation, checks no domain and starts no review. The Admin assumed that nothing is stored before **Save changes** is clicked, and logos are the exception.

*Fix.* She uploaded the old logo again, and that upload also saved on the spot.

*Wider finding.* Other edits to the live app wait for **Save changes**, but that click is the last step. A mistyped redirect URI would be saved with no confirmation, domain check or Anthropic review behind it.

*Why testing didn't reveal this.* Invoiced billing alters nothing during testing. Its three effects come later: publishing has no review; publishing needs no domain proof, homepage or redirect URI rule, though client authentication is still required; and changes to the live app save without follow-up checks.

*Actions.*
1. Touch the logo only when the final file is approved.
2. Have a second teammate read each edit before anyone clicks **Save changes**.